**Design note: moving an agent from the Messages API to Claude Managed Agents under Legacy ZDR**

**Context.** Our organization has a legacy zero data retention (Legacy ZDR) arrangement with Anthropic. The agent currently calls the Messages API, and we are considering Claude Managed Agents.

**How we rated the current build.** Anthropic's eligibility tables give each feature one of three values per arrangement (Legacy ZDR, the beta Enterprise Frontier Safeguards ZDR, and HIPAA readiness):

- "Yes" is full eligibility. For a Covered Model, such as Claude Opus 5.6, a Legacy ZDR "Yes" counts only when the organization qualifies to use that model under Legacy ZDR.
- "Yes (qualified)" means that prompts and Claude's outputs aren't stored, while a bounded technical artifact is kept briefly so that the feature can work. The Details column names the artifact.
- "No" means not eligible.

Citations and effort, which the agent uses, are both "Yes".

**Finding.** Those ratings don't carry over. The platform features table lists features that relate to both products, but it states eligibility in the Messages API only. Within Claude Managed Agents, no feature is eligible for Legacy ZDR or HIPAA readiness. The single exception is self-hosted Managed Agents, under Legacy ZDR.

**Risk.** We can't count on errors to reveal a mistake. Unless a feature's Details entry says otherwise, the Claude API shouldn't be relied on to block a feature rated "No" under Legacy ZDR. Whatever data that feature handles leaves the arrangement and is kept according to the feature's own documented retention policy.

**Options.** To keep the workload under Legacy ZDR, we can stay on the Messages API with eligible features or evaluate self-hosted Managed Agents.